**Three ways to get a 400 with no compaction involved**

Trimming history by deleting a text block from a past user turn failed with a 400 error in Anthropic's November 9, 2026 run on the Claude API. Extending `tools` by one tool failed the same way, as did changing the system prompt's wording. The conversation had no compaction, there was one per model, and the models were Claude Fable 5.2 and Claude Opus 5.5 with adaptive thinking. All of these Messages API requests carried `prefix_mismatch_behavior` set to `"error"`.